Whenever an on-call shift changes, a cloud-misconfiguration assistant on Amazon Bedrock rewrites its system prompt to name the new analyst, even in the middle of a conversation. It runs on Claude Mythos 5.1, and an upgrade is planned.

This habit will break on Claude Mythos 5.2, which is available only to organizations verified through Anthropic's verification programs. The prefix check catches edits to `system`, `tools` or earlier messages made before thinking blocks (the model's earlier reasoning) are sent back. A Claude Mythos 5.2 request that fails the check receives a 400 error, and on Amazon Bedrock that error is a breaking change from Claude Mythos 5.1.

Before upgrading, the developer runs the prefix check test against `claude-mythos-5-2` itself, fixes every `prefix_binding_mismatch` entry it reports, and keeps the conversation history append-only. An append-only history also keeps the prompt cache warm.